When a switch to your own new certificate authority (CA) has to be undone on a Claude Enterprise MCP tunnel, both CAs stay unrevoked until the return is complete. The old CA qualifies only if still active with over 90 days remaining, and it must not be revoked. Docker Compose installs redo issuing and checking with the old files and copy the certificate to added hosts. Revoking the unused certificate comes last, along with deleting the new Secret on Helm. Helm installs run setup and verify against the old `ca.crt` after restoring the old Secret name in `certificates.caSecret`.